**Where's the unlink button? I want to detach a project from one Anthropic organization and attach it to another for Claude user profiles.**

You can't do that on your own. A link connects a Google Cloud project on Claude Models on Google Cloud (Google managed), or an AWS account on Amazon Bedrock, to the organization that creates your user profiles. You can't unlink one yourself, and the Verification Portal refuses an account or project that's already linked to a different organization. Moving the link goes through your Anthropic account team, as does linking more accounts or projects than the portal's limit allows. For future links, choose the organization first: if you also serve end customers on the Claude API, create every user profile in the organization that serves them there.